An error scrolls past while a developer at a catering platform deploys a corrected address for its Claude Enterprise MCP tunnel. Pressing the up arrow and retrying blindly is one impulse, and reinstalling from scratch is another.

For an install whose server certificate the setup component issues, the documented response to a setup failure has two parts. Correct the setup error first. Then repeat what launched setup: the `helm upgrade` command on Helm, the setup command on Docker Compose, or the sync on Argo CD. This holds whether the domain or the ID is being corrected.

On Helm, new pods can't start after the stored domain is removed until setup passes, so an unfixed error keeps them blocked. A research preview tunnel can use these instructions only on release 3.0.0 or later.